Joining files could leave a protocol unreadable, cut short, lacking a section header or with broken markdown. To catch those problems, Claude is instructed to read the combined `protocol_complete.md` once it has been concatenated and to check readability, the presence of all 12 section headers, the absence of missing or truncated content, and intact formatting. The instruction belongs to Step 5, "Concatenate Final Protocol", of the clinical-trial-protocol skill in the healthcare plugin of Anthropic's anthropics/healthcare repository.